A neuroscientist holds a model trained on a labeled atlas and a fresh set of unlabeled cells with matching genes. He needs to connect the two, and he wants to know whether more training on his own cells is required.

The label transfer workflow of the scvi-tools skill, in the bio-research plugin of Anthropic's knowledge-work-plugins repository, maps the new cells (the query, `adata_query`) to the trained scANVI reference model (`scanvi_ref`) in two calls. `prepare_query_anndata` readies the query for mapping, and `load_query_data` creates a query model from the reference. The skill describes fine-tuning that model on the query as "optional but recommended", and shows it with `max_epochs=100` and a weight decay of 0.0.

```python
scvi.model.SCANVI.prepare_query_anndata(adata_query, scanvi_ref)

scanvi_query = scvi.model.SCANVI.load_query_data(
    adata_query,
    scanvi_ref
)

scanvi_query.train(
    max_epochs=100,
    plan_kwargs={"weight_decay": 0.0}
)
```